Diego sells cycling gear online. In Microsoft Clarity he notices that shoppers who clicked the size chart often went on to buy, and he is about to tell his business partner that the chart causes sales.

He would do well to first use `clarity-conversion-map-contract`, a skill in the Clarity Insights Skills - Automations.app plugin on the Claude marketplace. It interprets Clarity e-commerce conversion maps and clicked-area outcome associations, the links between areas that people click and the outcomes that follow. The skill uses the exact displayed definitions, keeps revenue denominators separate, and applies guardrails against causal claims. That last part bears directly on Diego's plan: his observation about the size chart is an association between a clicked area and purchases, and the skill guards against presenting it as a cause.